**Surely Anthropic keeps calling my AI security server on every request even while it's throwing errors?**

Not indefinitely. With Inference hooks for Claude Enterprise, a request whose check fails because your server is unreachable, returns an error or misses the verdict timeout falls to your organization's failure handling setting. That setting has two options: block the request, or allow it to proceed without inspection.

Sustained failures attributable to your server trip a circuit breaker. Anthropic then stops contacting the server and applies the same failure handling setting to every request, which means everything is blocked or everything goes through uninspected, depending on your choice. The breaker can reset automatically when your server returns verdicts again.